A restaurant-booking startup is switching its Claude Haiku 4.5 coding agent to a more assertive prompt about seeking a second opinion. The maintainer worries about losing existing instructions on when to ask and how seriously to take the answer.

Those instructions concern the beta advisor tool, which lets an executor model consult a stronger advisor model. Anthropic's alternative Haiku system prompt, meant for predominantly coding or write-task workloads, keeps them. One block restates the standard timing guidance (call before substantive work, when stuck, when changing approach, when finished) and the standard advice guidance (weigh the advice seriously, reconcile conflicts with another call).

Two paragraphs are new. One directs the executor to the advisor for design, architecture and risk questions. The other is a "Hard rule" checkpoint before the first state-changing action. The maintainer can therefore delete the two standard blocks rather than stacking them alongside.